**When the Claude API deletes External Storage immediately**

Three kinds of External Storage (buckets that an organization registers from its own cloud account) can be deleted from the Claude API immediately: storage pending configuration, available storage, and active storage that was never attached. Immediate deletion does not apply if an Enterprise Frontier Safeguards workspace policy lists the storage. For storage outside these conditions, the API answers with a 400 that explains the next step. The request is `DELETE /v1/organizations/external_storage/{external_storage_id}`, the beta Organization endpoint named Delete External Storage.